**Token or certificate: what has to restart?**

An MCP tunnel on Claude Platform (research preview) deployed with Docker Compose has two credentials that change over time. The tunnel token is passed to the `cloudflared` container through `TUNNEL_TOKEN`. The server certificate is the file that the proxy configuration names in `tls.cert_file`. Replicas on several VMs all work with one token and one set of certificates: a new host gets a copy of `mcp-tunnel/`, a `TUNNEL_TOKEN` value, and `docker compose up -d`.

| | Tunnel token | Server certificate |
|---|---|---|
| Used by | cloudflared | the proxy |
| After a change | restart cloudflared | no restart |

**A new token means restarting cloudflared.** With programmatic access, you first increment `--token-version` and export the Workload Identity Federation variables. Three commands inside `mcp-tunnel/` then complete the rotation:

```bash
docker compose run --rm setup
export TUNNEL_TOKEN=$(sudo cat data/tunnel-token)
docker compose up -d cloudflared
```

Without programmatic access, you click **Rotate token** on the tunnel detail page in the Claude Console, and the old token is invalid immediately. From then until every host has the new `TUNNEL_TOKEN` and has run `docker compose up -d cloudflared`, a host whose cloudflared crashes or goes through a reboot is unable to reconnect. Update the hosts without delay.

**A new certificate is picked up automatically.** The proxy polls `tls.cert_file` and reloads it, whether the setup component or a manual `openssl` run produced the file. A manual renewal also needs no new CA registration: your existing CA signs the new server certificate, which replaces `data/tls.crt`, and the CA registered in the Console stays as it is.